**Our chat UI lets users flip `thinking.display` whenever they like. Will that wreck the reasoning already stored in a Claude Sonnet 5.6 thread?**

It won't. Claude Sonnet 5.6 has preserved thinking, so the Claude API runs a prefix check on the thinking blocks you send back, confirming that the content ahead of each block matches what was there when Claude produced it. That content is `system`, `tools`, and the messages, and nothing else in the request gets compared. A new `thinking.display` value on a later turn therefore can't make older thinking fail the check. The same goes for `model`, `effort`, `max_tokens`, `tool_choice`, and `metadata`. Just make sure the toggle doesn't also rewrite your system prompt or edit an earlier message, since either of those does count as a change.